**Stop asking for JSON and define a tool instead**

A bookkeeper's son, Daniel, writes a script that sends financial statements to Claude on Amazon Bedrock. His prompt ends with a long plea to answer only in JSON with a balance and a list of insights, and he wants something sturdier than wording.

Tool-based structured output turns the request around. Daniel does not ask Claude to format its reply as JSON. He creates a tool whose input parameters match the exact structure of the data he wants: for example, an `analyze_financial_statement` tool with a required integer `balance` and a required array `key_insights`.

Claude then "calls" this tool and passes the extracted data as the arguments. Those arguments are the structured result, so Daniel's script reads the balance and insights from the tool call. This is more reliable than prompt-based extraction, though it takes more setup.